Typing `yes` should come only after you have read the plan, and that holds for every apply of this file, not just the first. Stop if the first plan shows anything to destroy. The bucket's name, its region, and the KMS key's ARN are among the outputs listed when the run finishes with `Apply complete!`. These rules govern the Terraform file for Amazon S3 customer-owned storage in Enterprise Frontier Safeguards (beta), which you run unedited with the prefilled commands from the Claude Console's **Connect storage** dialog.